An auction house drafts catalog descriptions with Claude, and its engineer runs each eval case only twice to save time. Round five scores lower on the cases she studied but higher on the held-out ones. Round six then lands exactly level with round four.

Eval hill-climbing, which improves a Claude-powered app in repeated rounds against a fixed eval, has a rule for each outcome. The studied cases are the train split, the held-out cases are the test split, and each repeat of a case is a rep. When test rises while train falls at low rep counts, the result is treated as noise. Round five's change stays only if a second run shows the same pattern.

The tie is simpler to settle: when two rounds score the same, the later round is preferred, so round six wins over round four.